**I'm new to Claude and keep hearing about "monthly API credits." Which plans come with those?**

Monthly API credits are offered for Claude Max, Ultra, and Team plans. You view them in the Claude Console, inside the Console organization linked to your plan: open Settings > Billing there, and every credit is listed along with its amount and expiry date. API usage in that linked organization is never charged to your Claude plan. Keep them distinct from usage credits, which Pro, Max, and Ultra subscribers can enable and purchase. Each usage credit purchase is charged separately from the subscription and comes with its own receipt.